The `/document/` path segment follows www.anthropic.com in four Claude system card URLs:

- https://www.anthropic.com/document/claude-opus-5-6-sonnet-5-6-system-card (Claude Opus 5.6 and Sonnet 5.6)
- https://www.anthropic.com/document/claude-fable-5-2-mythos-5-2-system-card (Claude Fable 5.2 and Mythos 5.2)
- https://www.anthropic.com/document/claude-haiku-5-5-system-card (Claude Haiku 5.5)
- https://www.anthropic.com/document/claude-sonnet-5-5-system-card (Claude Sonnet 5.5)

It is absent from the Claude Opus 5.5 System Card URL, which is https://www.anthropic.com/claude-opus-5-5-system-card.